Bringing an offline SRE Agent panel to life on Claude Managed Agents is the whole task of one Code with Claude workshop. The panel sits on every page of a Streamlit on-call dashboard and at first reads "agent offline". Everything around it already works: Metrics, Logs and Deploys are fed by mock data describing a fictional e-commerce stack. Anthropic publishes this exercise in anthropics/cwc-workshops as Ship Your First Managed Agent.